**Before bumping SDK versions across our services: which languages need code changes for Claude Managed Agents per-tool settings?**

Check the services written in Go, Java, C# and PHP. In those four, the `configs` array on `agent_toolset_20260401` is a union of per-tool types, and each entry has to be built from the type for its tool, for example `BetaManagedAgentsWebFetchToolConfigParams` for `web_fetch`. Code written against an SDK in which all tools shared one config type must change how it constructs those entries.

Python, TypeScript and Ruby are unaffected when their dicts and hashes contain just `name`, `enabled` and `permission_policy`. An entry with this content stays as it is:

```json
{ "name": "bash", "enabled": true, "permission_policy": { "type": "always_ask" } }
```